**Am I right that JQL accepts something like "four hours ago" without me computing a timestamp?**

Yes. JQL, Jira's query language, supports relative date math, and `-4h` is one of the examples given by the jira-api skill in Anthropic's claude-tag-plugins repository, along with `-1d` and `-1w`. Used with a date clause it looks like this:

```
updated >= -4h
```

Absolute dates are accepted too. The skill's JQL reference shows a plain date written as `2025-06-01` and a date with a time written as `"2025/06/01 14:30"`. The second form appears in double quotes and uses slashes, while the first uses hyphens and no quotes.